Monday's team meeting is an hour away, and the regional sales director needs to say where outreach stands across several campaigns without opening each one. With the XO Medtech plugin added to Claude, the skill for this is `campaign-health-check`. It summarizes how one XO Medtech campaign is doing, or all of them together, and its summary covers four things: outreach progress, what is overdue, who replied, and what to do next. The plugin's listing says the skill is for requests such as a campaign status. The director can ask for the status of a single campaign by name or ask about all campaigns at once, and bring the overdue items and replies to the meeting.